Champion, Economic Buyer, Technical Evaluator, End User and Gatekeeper are the five personas that Common Room can assign to a contact, alongside professional background and influence signals. Claude gets this material from the `sparkSummary` property, and adds `recentSparkSummaries` if the user wants to know how engagement has shifted over time. The feature behind both properties is Spark, and the instructions for reading it come from the contact-research skill in the Common Room plugin.